Flagging transactions over $10,000 to certain countries is one institution's monitoring rule; watching velocity patterns or merchant categories is another's. Every bank must monitor transactions, but the criteria differ widely, and supporting each variant used to mean writing custom code. According to Anthropic's customer case study, configuration now handles these differences without rebuilding, in the system that the compliance company Parcha runs on the Claude Agent SDK.